**Claude Docs: embedded charts and diagrams are snapshots**

Claude Docs is the Claude feature for living documents, which are rich-text pages that a person and Claude write together. It is available on paid plans, and on Team and Enterprise an admin must have the doc experience turned on. Claude can pull data from connected tools into charts and diagrams inside the page. Those charts and diagrams do not update on their own. Each one keeps the data it had when Claude built it until someone asks Claude to refresh it.